Someone at a genealogy-research service wrote three shell commands to write, fetch, and remove a throwaway value in the company's secret manager. The aim was to prove that a self-hosted Claude Managed Agents server could store its agents' credentials there.

The server binary already has this test:

```bash
./cma-server validate-store -config /etc/cma-server/config.yaml
```

That is the form for a host. `validate-store` checks the secret manager setup without starting the server. It creates a test secret under the prefix (the name prefix reserved for the server in the `secret_store` section of its settings file), reads the secret, and deletes it.

A run that passes ends with a line that says `pass` and exits with code `0`. Run the command where the server runs and with the server's environment, before the first start and after any policy change.